A language-practice app moves learners from a warm-up chat to a quiz partway through a session. To change Claude's instructions at that point, the developer has been slipping them into the learner's next message, mixed in with what the learner typed.

On supporting models, the Claude Messages API accepts messages with `role: "system"` in the middle of a conversation. No beta header is needed. The app can add its new instruction as a separate entry in the `messages` list that it sends through the Anthropic Python SDK:

```python
messages.append({"role": "system", "content": "The quiz starts now. Ask one question at a time."})
```

Two conditions apply. The model in use has to be one that supports mid-conversation system messages, so the developer confirms this before relying on it. The list must also still begin with a `user` message.